Claude Tag, which puts Claude in a team channel as @Claude, can take a bug report from an engineering channel through to a proposed fix. Two things have to be in place first: Claude Tag is in the channel, and the repository is connected. A team member then replies to the report and asks for a fix. Claude reproduces the bug, tracks down its cause and opens a draft pull request with the change.